A developer at a company selling a Claude-based code review service wants to get ahead on paperwork. The organization that staff use will be connected to the customer-facing one next week, and he intends to sign in with it today, accept whatever terms appear, and ask for data not to be retained.

Each of those steps can block the link. To get Enterprise Frontier Safeguards (EFS), a beta feature on Claude Platform, the staff organization, called the internal organization, is linked to the organization carrying customers' traffic. Until it is linked, three things should not happen:

- Using it to open the Verification Portal at portal.anthropic.com.
- Using it to accept terms.
- Requesting zero data retention (ZDR) for it.

He should wait for the link, which an admin of both organizations makes by selecting the customer-traffic organization in the portal.